At a software reseller, a sales operations engineer named Lucía has an automation that updates a customer record whenever a call ends. It has one handler for the person who placed the call and another for the person who received it, and she needs the new event names for each.

The Zoom Phone webhook migration map, part of the phone skill in the Zoom plugin (a partner-built Claude plugin in the anthropics/knowledge-work-plugins repository), lists a separate chain for the callee, who receives the call, and the caller, who places it:

```
phone.callee_call_log_completed -> phone.callee_call_history_completed -> phone.callee_call_element_completed
phone.caller_call_log_completed -> phone.caller_call_history_completed -> phone.caller_call_element_completed
```

In both chains only the middle of the name changes, from `call_log` to `call_history` and then to `call_element`. Lucía updates both handlers, since each side has its own event name. The notes give May 2026 as full deprecation for the legacy Call Log webhooks (v1).